A code-review bot written in TypeScript calls `client.messages.create` with Claude Fable 5.2. Its maintainer wants Claude Opus 4.8 to take over whenever the first model declines a pull request on policy grounds, and wants to know exactly what to change in the call.

Server-side refusal fallbacks in the Claude API cover this: after a decline, the API re-runs the same request on a second model within the same call. The feature is in beta, so three edits are needed. The call moves to the beta namespace, `client.beta.messages.create`. The `betas` array gains `server-side-fallback-2026-07-01`. The `fallbacks` array names the model that should step in.

```typescript
const response = await client.beta.messages.create({
  model: "claude-fable-5-2",
  max_tokens: 16000,
  betas: ["server-side-fallback-2026-07-01"],
  fallbacks: [{ model: "claude-opus-4-8" }],
  messages: [{ role: "user", content: "Review this diff: ..." }],
});
```